`api_key` and `auth_token` can't be used in an Anthropic Terraform provider block for Claude Managed Agents on Amazon Bedrock, and neither can `profile`, `organization_id` or `base_url`. All five arguments are unavailable once `platform` is `"bedrock"`. On this platform the provider authenticates by signing requests with AWS credentials, and a block that omits all five looks like this:

```hcl
provider "anthropic" {
  platform       = "bedrock"
  aws_region     = "us-east-1"
  aws_account_id = "123456789012"
  workspace_id   = "proj_01AbCdEf23GhIj"
}
```